**Q:** Our teams spin up dozens of Slack channels a week. After limiting Claude Tag to an allowlist, do I need a watcher that sets `enabled` to `false` whenever someone invites Claude somewhere new?

**A:** You don't. Once an organization owner has turned off the **Enable Claude Tag in Slack** default, and stored `enabled: true` values are cleared from workspaces and unapproved channels, a channel that Claude is invited to later inherits the default. Claude stays off there.

Both conditions matter, because a channel inherits from its workspace as well as from the organization's Slack defaults. When a new channel is approved, set it up with `enabled` set to `true` through the Claude Tag API (beta, Claude Enterprise organizations only) and attach the Bundles (named sets of access) it needs.